`RecordingSession` is a sample C++ class in the Zoom plugin's Meeting SDK Bot (Linux) guide. It shows explicit management of the recording lifecycle, with raw recording treated as a capability switch plus media subscriptions, through `start()` and `stop()` methods. `start()` throws a distinct error for each failed step:

```cpp
auto* recordCtrl = meetingService->GetMeetingRecordingController();
if (!recordCtrl) {
    throw std::runtime_error("recording_controller_unavailable");
}

SDKError canRecord = recordCtrl->CanStartRawRecording();
if (canRecord != SDKERR_SUCCESS) {
    throw std::runtime_error("raw_recording_not_permitted");
}

SDKError err = recordCtrl->StartRawRecording();
if (err != SDKERR_SUCCESS) {
    throw std::runtime_error("start_raw_recording_failed");
}
```